**When a local `managed-settings.json` key has no effect**

An administrator may find that a key in a device's `managed-settings.json`, or in a policy pushed by MDM, no longer changes how Claude Code behaves, while `env`, `forceRemoteSettingsRefresh` and the sandbox lock keys continue to be read. Those are among the keys that Claude Code takes from all admin sources. Most of the remaining local keys are disregarded by default because a higher-ranking source is supplying settings to the device. That source is the Claude apps gateway, whose delivered settings take first place.